Olga's logistics team runs its own shipment-tracking service, and she wants Claude to query it while she debugs routing code. She clicks **+** next to the prompt box in the Claude Desktop Code tab, browses the connector directory, and finds no entry for it. Until now she has been pasting query results into the chat.

Connectors are MCP servers with a graphical setup flow, and the directory isn't the only way to bring in an integration. For one that isn't listed, Olga has two routes: she can add an MCP server manually, or she can create a custom connector. Custom connectors using remote MCP are explained at https://support.claude.com/en/articles/11175166-getting-started-with-custom-connectors-using-remote-mcp.